An engineer at a logistics company needs `unshare` to work in commands that Claude Code runs on WSL2. She reasons that letting them create user namespaces is harmless, because her credential files are already blocked and the sandbox protects certain paths.

That reasoning doesn't hold once `sandbox.allowNestedUserNamespaces` is `true`. The key, available in Claude Code v2.1.305 or later on Linux and WSL2, loosens Bash sandboxing so that code from a sandboxed command can end up running outside it. She should not rely on any of the sandbox's restrictions to stop a malicious command. That includes protected paths and `credentials.files` entries, the list of credential files guarded from sandboxed commands. In the sandbox's auto-allow mode, such a command can also run without a permission prompt.

Her company has a security team, so her next step is to check with them before turning the key on.